The issuer entry in the single sign-on setup of a self-hosted Claude Managed Agents server has an `audiences` list whose order affects the browser console. The console compares each token with the first entry only. It signs people in through the identity provider application registered for the terminal login, the one that lets developers log in from a terminal, so that application's audience must lead the list.